Before approving study time for five analysts, a team manager needs to write down what they should be able to do afterwards. He is looking at the Bedrock Edition of Anthropic's Prompt Engineering Interactive Tutorial, found in the anthropics/courses GitHub repository, and wants its promised outcomes.

The course's README lists four things a learner will be able to do after completing it:

1. Master the basic structure of a good prompt.
2. Recognize common failure modes and learn the '80/20' techniques to address them.
3. Understand Claude's strengths and weaknesses.
4. Build strong prompts from scratch for common use cases.

These are the goals the tutorial states for itself. The manager copies them into his training plan: prompt structure, failure modes with their '80/20' fixes, knowledge of where Claude is strong and weak, and prompts built from nothing for common use cases.